**How large can screenshots be for computer use on Claude Opus 4.8, and should I just send the biggest size allowed?**

Computer use, the capability that lets Claude operate a computer, works on Claude Opus 4.8 across a range of resolutions, with a maximum of 2576px / 3.75MP (megapixels).

The ceiling is not a size you are required to use. In Anthropic's internal computer use testing, images sent at 1080p gave a good balance between performance and cost, which makes 1080p a sensible starting point. Workloads that are particularly sensitive to cost can go lower, to 720p or 1366×768. Run tests on your own tasks to determine which resolution suits your use case best.